Support engineers at a hosting company paste long logs into an internal assistant, and the prompt box shows each paste as a separate chip below the typed question. The developer has been gluing the chips onto the question himself. The TypeScript Agent SDK handles this with the `pasted_content` field of `SDKUserMessage`, available in Agent SDK v0.3.277 or later. It takes one entry per paste, each a string or an array of content blocks.

```typescript
const message: SDKUserMessage = {
  type: "user",
  message: { role: "user", content: "Why did this deploy fail?" },
  pasted_content: [buildLog, serverLog],
  parent_tool_use_id: null,
};
```

Claude Code appends each entry's text after the typed text, in order, and may wrap each paste in `<pasted_content>` tags. Non-text blocks are ignored, so images and documents go in `message.content`. If the entries plus the content blocks inside them number more than 1,000, Claude Code ignores the whole field.